**Q: What did Vapi's CEO say Claude was better at when powering Composer?**

Jordan Dearsley, Vapi's CEO and co-founder, pointed to function calling, in which a model invokes a tool with arguments that must match the tool's schema. Composer is Vapi's agent for building voice agents through conversation. In Dearsley's words, "Claude's function-calling behavior under the kinds of agentic workloads Composer runs is meaningfully more reliable than alternatives we have tested." He said Claude got the schema right on the first try more consistently when Composer updated an assistant's prompt, added a new squad member, ran a simulation or pulled a call log. This is Vapi's assessment after testing Claude Opus, Sonnet and Haiku against other providers' models, and the Claude case study quoting him names no specific model versions.